A team lead at a small software studio has three kinds of Claude usage to think about: direct calls to the Claude API, an application built on an SDK, and engineers working in Claude Code. If he moves away from static keys, he does not want to discover later that one of these paths still needs the old secret.

Workload Identity Federation (WIF), which authenticates workloads with short-lived OIDC tokens from an organization's own identity provider in place of long-lived API keys, covers all Claude API endpoints. That coverage includes reaching those endpoints through the SDKs and through Claude Code. All three of his paths therefore fall within WIF. Setup happens in the Claude Console, where he defines issuers and federation rules.